A wedding speech writer app streams drafts onto the screen, and its developer sees no reason to plan for blocked output. He never enabled any safety option, so he assumes that every draft runs to completion.

In the Messages API, streaming refusals are always on. Safety classifiers check a response while it streams and can stop it for a possible policy violation, so any stream can end with `stop_reason` `"refusal"`. The stream closes normally, with no error event. This Python SDK handler checks the final message:

```python
client = anthropic.Anthropic()
messages = [{"role": "user", "content": "Draft a short toast for my sister."}]

with client.messages.stream(
    model="claude-opus-5-6",
    max_tokens=1024,
    messages=messages,
) as stream:
    for text in stream.text_stream:
        print(text, end="", flush=True)
    response = stream.get_final_message()

if response.stop_reason == "refusal":
    messages.pop()
    print("\n[This response was stopped. Try rephrasing your message.]")
```

Popping the declined turn matters, because later requests to the same model keep getting refusals while it stays in the history.